`EnvironmentWorker`, the SDK helper that runs the poll, dispatch and tool-execute loop for Claude Managed Agents self-hosted sandboxes, is set up with the environment key (`ANTHROPIC_ENVIRONMENT_KEY`) in two places. The client receives it as `auth_token=` in Python or `authToken` in TypeScript. The worker receives the same value as `environment_key=` in Python or `environmentKey` in TypeScript. The client half looks like this in Python:

```python
import os
from anthropic import AsyncAnthropic

environment_key = os.environ["ANTHROPIC_ENVIRONMENT_KEY"]
client = AsyncAnthropic(auth_token=environment_key)
```